**Got a `deployment.paused` webhook overnight and nobody on my team paused anything. I'm guessing we hit a rate limit?**

A rate limit is not the cause. In Claude Managed Agents (beta), recoverable failures, rate limits included, do not pause a deployment.

`deployment.paused` fires in two situations. One is a pause that someone requested. The other is an automatic pause, which occurs when a scheduled run fails with an unrecoverable error. An archived subagent and an archived environment are examples of such errors. If no one requested the pause, look for that kind of failure: check whether something the deployment depends on was archived. When the deployment is later unpaused and its schedule resumes, `deployment.unpaused` fires.